`max_tokens` is the value in a Claude Messages API request that limits how long a reply can be. A reply that reaches the limit is incomplete. On Claude Opus 5.5 (`claude-opus-5-5`), the value also covers any thinking that Claude does before answering, so it needs room for the thinking as well as the reply. This Anthropic Python SDK example, where `client` is `anthropic.Anthropic()` and `question` holds the user's question, sets it to 1024:

```python
with client.messages.stream(
    model="claude-opus-5-5",
    max_tokens=1024,
    messages=[{"role": "user", "content": question}],
) as stream:
    for text in stream.text_stream:
        print(text, end="", flush=True)
```